`demo_common`, the shared host code for the four example demos in Anthropic's anthropics/commerce-agents repository, keeps sessions, carts and staged changes in the memory of one process. A staged change is a write by the merchant agent that is held until a person approves it. Because all of this state sits in a single process's memory, the examples run one worker.